An ethicist has been invited to join an outside panel overseeing a blinded trial. Before accepting, he asks who else sits on it, how often it gathers and what it decides.

Anthropic's clinical-trial-protocol skill (anthropics/life-sciences repository) describes this panel, the data and safety monitoring board (DSMB), in its Section 10.6 guidance. A DSMB has 3-7 independent experts, drawn from clinical, biostatistician and ethicist roles, and operates under a formal charter. The protocol picks a meeting frequency of quarterly, semi-annually or annually. Closed sessions deal with unblinded data, while open sessions deal with blinded data.

The board reviews unblinded safety and efficacy data, assesses benefit against risk, and evaluates the stopping rules. It then recommends that the study continue, be modified or be terminated.